**Shell walkthrough: finding out why Friday's job left no session**

An operator has a terminal, an API key and a complaint: the weekly job produced nothing. The job is a scheduled deployment in Claude Managed Agents, so raw HTTP calls need the `managed-agents-2026-04-01` beta header.

Searching for a session is the wrong start, because a rejected trigger never creates one. Deployment runs exist for this case. Every trigger attempt writes a run record (prefix `drun_`), which makes failures auditable independently of the session lifecycle.

First, ask for failures only:

```bash
curl -fsSL "https://api.anthropic.com/v1/deployment_runs?deployment_id=depl_01xyz&has_error=true" \
  -H "x-api-key: $ANTHROPIC_API_KEY" \
  -H "anthropic-version: 2026-10-21" \
  -H "anthropic-beta: managed-agents-2026-04-01"
```

In the TypeScript SDK the same query is `client.beta.deploymentRuns.list({ deployment_id: deployment.id, has_error: true })`, consumed with `for await`.

With an ID in hand, fetch that run alone through `GET /v1/deployment_runs/{deployment_run_id}`, or `client.beta.deployment_runs.retrieve(run_id)` in Python. The ID can also come from a `deployment_run.*` webhook event, as `data.deployment_run_id`. The result:

```json
{
  "type": "deployment_run",
  "id": "drun_01abc124",
  "deployment_id": "depl_01xyz",
  "trigger_context": { "type": "schedule", "scheduled_at": "2026-05-09T00:00:00Z" },
  "session_id": null,
  "error": { "type": "environment_archived_error", "message": "environment `env_01abc` is archived" },
  "agent": { "type": "agent", "id": "agent_01ghi789", "version": 3 },
  "created_at": "2026-05-09T00:00:01Z"
}
```

The schedule did trigger, as `trigger_context` shows. `session_id` is null because creation was rejected, and `error.type` names the reason: the environment had been archived. `agent` records that version 3 of `agent_01ghi789` was involved. Had the run succeeded, it would hold a `session_id` to follow through the event stream or webhooks.